Keeping track of where Claude is deployed and controlling what it may do is the job of one security listing added to Claude Marketplace on November 4, 2026. Permissions are governed before Claude runs, policy is enforced on prompts, files and tool calls, and deployments are inventoried. Red teaming, in which testers act as attackers, helps teams check those controls. The product, as Anthropic describes it, is Cyera Agent Guardian.